On an employee's last day, a Claude Enterprise offboarding script usually knows an email address, while removal works by user ID. The Python SDK bridges the two:

```python
client = anthropic.Anthropic()

users = client.organization.users.list(email="departing@example.com")
```

No member in the result points to a person who had not yet joined, and the step for them is to find their `pending` invite in the invite list and withdraw it. When a member does come back, their `id` goes into the Admin API request that removes them and sends any seat back to the pool: `DELETE /v1/organizations/users/{user_id}`.